**Q: `GetEnvironment` on Claude Platform on AWS: exact scope?**

This AWS IAM action authorizes four read routes for a Claude Managed Agents environment:

- `GET /v1/environments/{id}` reads the environment.
- `GET /v1/environments/{id}/work` reads its work.
- `GET /v1/environments/{id}/work/{work_id}` reads a single work item.
- `GET /v1/environments/{id}/work/stats` reads work statistics.

One `GET` under the same path sits outside that scope. Polling with `GET /v1/environments/{id}/work/poll` requires `ProcessEnvironmentWork`, so a principal with only `GetEnvironment` can inspect work but can't poll for it. Listing all environments with `GET /v1/environments` is also separate and uses `ListEnvironments`.